The Human Design plugin, according to its listing in the Claude plugin marketplace, provides six things. Each project gets its own design identity, and the colour is chosen to fit the business domain. The plugin covers every interaction state and uses real photographs. Its scroll motion, the listing says, "costs no speed or SEO," and Chrome renders are used to measure the result.